The happy path works in a Ruby app where an Anthropic-hosted agent reviews architectural drawing lists. The rough edges do not: the interface cannot tell whether something is still waiting or already handled, the stop button is unreliable, and attached files cause surprises.

The `claude-api` skill, bundled with Claude Code, carries client patterns for Claude Managed Agents (beta) that match these symptoms. The `processed_at` gate separates queued from processed. Interrupt handling addresses the stop button, and file-mount pitfalls cover the attachments. Lossless stream reconnect and credential handling complete the set.

The skill also has language-specific Managed Agents docs, Ruby included, on creating persistent agents, starting sessions, streaming events, and handling tool confirmations. Asking Claude to debug the Managed Agents code activates the skill automatically, and typing `/claude-api` invokes it manually.